A `content` field in the response to the one-token test request tells you that the LLM gateway is reachable and that your credential works. This test is the request you send directly to the gateway's `/v1/messages` path before opening Claude Code. An error naming an unknown model also counts as a pass for the URL and the credential, because the gateway had to authenticate the request before it could reject the model name.